Hiding a metric from view is different from failing to collect the data behind it. In the `/claude-api build-eval` workflow for Claude-powered apps, the choice of per-case metrics in `perf_fields` is purely a display decision. Whatever gets picked, the runner still captures `model` and `usage`. An owner who tracked only latency at first, and who later wants to compare what two prompts cost, can therefore still add `cost_usd`.